**Troubleshooting a Claude Desktop pilot for Claude for Government**

**The app connects to claude.ai instead of the agency's deployment.** This is what a fresh install of Claude Desktop does. It goes to Claude for Government only after it has the bootstrap address, the value that points it there. Agency settings follow at sign-in, so none are present before then.

**The pilot does not get started, or the model picker is empty.** Recheck the three prerequisites: administrator rights, a device that can reach Claude for Government, and a test account with a seat tier. The seat tier decides which models a member can use. An account without one can sign in, but Claude Desktop offers it no models.

**The app shows a pairing code.** That is the expected result of choosing Sign in with your organization. Sign-in finishes in the browser, after which you go back to Claude. The app may ask you to confirm the account, in which case you check the email address and select Continue. Because both programs take part, a fleet deployment has to allow the Claude Desktop app and users' browsers alike to reach the hosts listed in the Claude for Government documentation.

**A small window asks to apply settings.** Read the address that it lists. Select Allow after confirming that the address is on your agency's Claude for Government host.

**It is unclear whether the agency's settings arrived.** Set a short Claude Desktop banner on the Config page of the web portal. If settings are reaching the app, the banner should appear after sign-in.